Amara runs the agent behind a recipe app's help chat and has decided that none of her custom tools should supply links for it to open. Her first thought is an allow list with nothing in it. The `anthropic_beta_bedrock_agent` resource in the Anthropic Terraform provider, which manages a Managed Agents agent on Amazon Bedrock, does not accept that. Its `web_fetch.url_sources.client_tool_results.only.tools` lists the custom tools whose results contribute URLs that `web_fetch` may fetch. It needs 1 to 128 entries, each with a different name, and an empty list is rejected. Allowing no tool's results is expressed with "none":

```terraform
client_tool_results = { none = {} }
```

If she later wants links from one custom tool in the same `tools` array, she lists it:

```terraform
client_tool_results = {
  only = { tools = [{ name = "recipe_index" }] }
}
```